**The `slack_workspace` member and its `slack_workspace_id`**

`slack_workspace` is a member of `items.sources.environment_id` and `items.sources.guest_policy`, two attributes of the `anthropic_beta_claude_tag_slack_channels` data source in the Anthropic Terraform provider that report the settings level of a channel's setting. The member has a read-only string, `slack_workspace_id`, which is the workspace's identifier and starts with `slws_`. The data source's required top-level argument shares the name `slack_workspace_id` but takes Slack's identifier for the workspace, not the workspace object's `id`.

```
items.sources.environment_id.slack_workspace.slack_workspace_id
items.sources.guest_policy.slack_workspace.slack_workspace_id
```